`BrowserZoomInput` is an object type in the Claude Messages API that serves as the input of the browser `zoom` action. The action returns a cropped screenshot of a region of the browser viewport and scales that crop up for closer inspection, which is useful for small icons, buttons or text. The coordinates that mark out the region are in the same viewport-pixel space as a full screenshot.

```json
{ "region": [100, 40, 300, 120] }
```